Reviewing a draft outline, a supervising partner finds a confrontation claiming that the witness admitted three things on one date, backed by a single transcript page. She checks the page and finds only the third admission there.

The deposition-prep skill in Anthropic's litigation-legal plugin (repository anthropics/claude-for-legal) requires that a pinpoint cite, a citation to a specific place in the record, support the whole proposition. For a point that the witness said X, Y and Z, the cite must be verified to support all three. If it supports only Z, there are two fixes. One is to split the cite: "said X (Tr. p. 10), Y (Tr. p. 12), Z (Tr. p. 15)". The other is to narrow the proposition. A partial cite lets opposing counsel ask the witness to read more of the surrounding transcript, and the confrontation falls apart.